Bundle plugins in the Claude Tag API (beta, Claude Enterprise only) suit three situations. The first is a version-controlled list of the plugins Claude should load in Slack. The second is a pipeline that hands a plugin to a team. The third is a plugin that has to stop loading in Slack. A Bundle here is the Claude Tag object that gives Claude tools in the Slack channels and workspaces it's attached to and loads plugins into its sessions.